When a bucket registered as External Storage in the Claude API does not pass verification, the caller needs to know whether anything was altered and what to repair. Nothing is altered: the request makes no change. The list of repairs arrives in `failed_checks`, a field of the `BetaStorageVerificationFailedErrorDetails` object attached to the error. The beta External Storage endpoints at `/v1/organizations/external_storage` report this outcome with HTTP status 400 and the error code `storage_verification_failed`.